A comic book price guide has run on the Messages API with server-side search and fetch tools. Its configuration names trusted auction sites, limits the number of lookups, turns on citations and marks a cache point. The team is now rebuilding it as a managed agent and wonders how much can be pasted over.

On Claude Managed Agents (beta, header `managed-agents-2026-04-01`), the site restrictions keep their names. `allowed_domains` and `blocked_domains` go on the `web_search` and `web_fetch` entries in the agent toolset's `configs`. Three fields must be removed, because the toolset doesn't offer them: `max_uses`, `citations` and `cache_control`.

The domain lists need a review as well. Managed Agents caps each list at 64 domains, accepts only ASCII domains, and allows no path on a `web_fetch` domain.